If a Python script streams from the Claude API and its text does not appear token by token, the `print()` call is worth checking. Output has to be flushed after each fragment for it to show immediately, and the keyword argument that does so is `flush=True`. It applies to every print of streamed text, including the loop over the Python SDK's `stream.text_stream`.

```python
with client.messages.stream(
    model="claude-opus-5-6",
    max_tokens=64000,
    messages=[{"role": "user", "content": "Describe a busy market"}]
) as stream:
    for text in stream.text_stream:
        print(text, end="", flush=True)
```